# Troubleshooting: missing fields and missing events for Claude Code sessions

These entries cover gaps that appear when reading Claude Code session activities from the Compliance API endpoint GET `/v1/compliance/activities`. Each gap is expected behavior.

**A file was added to a session, but no `ccr_session_file_added` activity exists.**
This activity records a user adding a file to the session named in `session_id`, but some file additions do not produce it. A count of these activities can be lower than the number of files added.

**`ccr_session_file_added` has no `file_id`.**
The field is present for a file uploaded through the Files API and is omitted otherwise. When it is present (for example "file_01HX..."), the file's `platform_file_uploaded` activity carries the same ID.

**`size_bytes` is absent.**
The file's size in bytes is left out when it is not known.

**A user sent feedback, but no `ccr_session_feedback_submitted` activity exists.**
The activity covers feedback on a session that was sent to Anthropic with part of the transcript or with the ID of a model response in that session. Not every report of that kind is recorded this way.

**`ccr_session_created` lacks `agent_id` or `claude_project_id`.**
A session created with no Claude Code agent has no `agent_id`. A session created with no Claude project named has no `claude_project_id`, since the field reflects only what was named at creation.

**`runner_pool_id` is null.**
On `ccr_session_created`, `ccr_session_updated` and `ccr_session_deleted`, this field names the session's self-hosted runner pool at the time of the event. Null can mean that no self-hosted pool was involved, that the pool is unknown, or that the event predates the field.